Whether you build on Claude Platform on AWS, Claude Models on Google Cloud (Anthropic managed) or Claude Platform itself, one kind of organization follows different rules for the records of Anthropic personnel viewing data. It is the organization through which your customers' traffic passes, and the different rules go no further than it. This exception to the usual Access Transparency rules arises when you offer Enterprise Frontier Safeguards to your customers.